**When someone retags a Claude chat, can I tell from the Compliance API which tags were added and which were taken off?**

You can see which tag keys were affected. The Claude Compliance API activity feed (`GET /v1/compliance/activities`) records a change to a chat's tags as `claude_chat_tags_updated`, with `claude_chat_id` identifying the chat, for example "claude_chat_01HX...". Two optional arrays of strings split the change. `set_claude_project_tag_key_ids` holds the tagged IDs of tag keys whose value on the chat was set or changed, so a newly set value and an edited one appear in the same list. `removed_claude_project_tag_key_ids` holds the tagged IDs of tag keys whose value was removed from the chat. A single activity can set some keys and remove others.